An outdated mockup sits among the attachments of a project in the new projects experience, the claude.ai project kind that is one ongoing conversation coordinated by Claude. To remove only that file, save an export first if the file is still needed, then look up its current ID, since the ID from before the last save returns 404. Once the removal succeeds, the Compliance API no longer returns the attachment and its stored content is then erased, though deleting files of such a project can leave some content. The Claude Enterprise endpoint that receives the ID is Delete file.